# The overlap period in a self-supplied MCP tunnel CA change

A certificate authority (CA) signs the server certificate that a Claude Enterprise MCP tunnel's proxy serves. If you gave the tunnel a CA together with its private key (`caSecret` in Helm values, `--ca-dir` on the Docker Compose `setup` service), you replace it by running the old and new CAs side by side for a while.

This procedure is limited to installs that supplied both a CA and its key, because it puts the CA key into the deployment. Anyone able to read the namespace's Secrets on Kubernetes, or `data/` on Docker Compose, can read that key. Your company CA stays out of the deployment, and the new CA serves this tunnel only.

The overlap opens with three steps, all before any certificate is issued:

1. Print the old CA's fingerprint and record it.
2. Create the new CA.
3. Add the new CA to the tunnel, working with an Owner (an Owner or Primary Owner).

The setup component then issues a server certificate from the new CA. Those certificates last 90 days, and setup rejects a supplied CA that expires sooner than that. The same number limits a retreat during the overlap: you can return to the old CA only while it is active and has more than 90 days remaining.

Test the tunnel with a tool call once every install serves the new certificate. A passing test closes the overlap, and an Owner revokes the CA with the recorded fingerprint under **Certificates**. The procedure for a setup-created CA has the same wait. Any install still on a revoked CA fails requests immediately, until an Owner adds that CA again or you replace it.